SEP-2575, created on 2025-06-18, described the Model Context Protocol (MCP) of that time as not stateless by default. The specification then required an initialization handshake, an opening exchange between client and server that established session state. Once established, that state persisted for the duration of the connection. This describes MCP as it stood when the proposal was written; the current MCP specification and changelog are authoritative for present requirements.